**Tried adding Microsoft 365 to Claude with my company login and got an error saying an administrator must grant app permissions. What do I do?**

That error appears when you connect a work or school account before admin setup is finished. Ask your organization's Microsoft Entra Global Administrator to complete consent, a one-time step that every Microsoft Entra tenant needs. If you're on a Team or Enterprise plan, there is a second step on the Claude side: your Claude organization owner has to enable Microsoft 365 in organization settings. After setup is done, find Microsoft 365 in the list, click "Add," choose "Work or school account" if you're asked, and sign in with that account.